**How to add a follow-up message between tool turns in the Python tool runner**

Suppose you use the beta tool runner in Anthropic's Python SDK and want to add an instruction after each tool result. Calling `runner.append_messages()` inside the loop does this, and it also tells the runner that you are managing the message history for that iteration.

```python
runner = client.beta.messages.tool_runner(
    model="claude-opus-5-6",
    max_tokens=1024,
    max_iterations=10,
    tools=[get_weather],
    messages=[{"role": "user", "content": "What's the weather in San Francisco?"}],
)

for message in runner:
    if message.stop_reason != "tool_use":
        continue

    tool_response = runner.generate_tool_call_response()
    if tool_response is not None:
        runner.append_messages(
            message,
            tool_response,
            {"role": "user", "content": "Please be concise."},
        )
```

Here `client` is an `anthropic.Anthropic()` client and `get_weather` is a tool defined with `@beta_tool`.

1. **Check the stop reason first.** `generate_tool_call_response()` runs the tool calls in the turn, including those of a turn whose output didn't match its schema. On models later than Claude 5.5, the stop reason `schema_enforcement_failed` can mark such a turn. Calling the method only on `tool_use` avoids running those calls.
2. **Append all three items.** After you take over, the runner adds neither the assistant message nor the tool result. Passing `message` and `tool_response` ahead of the follow-up keeps the conversation valid and makes the turn count.
3. **Change state conditionally.** Both `if` statements leave the history alone when there is no tool call to handle, which lets the loop exit.
4. **Set a bound.** `max_iterations=10` limits how many times the loop can run. Other SDKs spell the option differently: `maxIterations` in C# and PHP, `.maxIterations()` in Java, and `MaxIterations` in Go.